**Get External Storage (Claude API, beta)**

Get External Storage is an endpoint of the Claude API's beta organization API. It retrieves one External Storage in the organization, meaning a storage bucket in the organization's own cloud account to which Anthropic writes inference data from attached Workspaces. The method is GET, and the storage to fetch is named in the path:

```
GET /v1/organizations/external_storage/{external_storage_id}
```

The response is a `BetaExternalStorage` object describing that single bucket.